**`availableModels` enforcement on the Claude apps gateway**

`availableModels` is the model allow-list in a Claude apps gateway managed policy, set in `gateway.yaml`. The gateway also enforces it server-side at `/v1/messages`, where a request for a denied model returns `400` no matter what the client sends. An empty list denies every model. Enforcement extends to the model that a session starts on before the developer has chosen one, so administrators need to start sessions on a model that the policy allows.